**Keeping one person's MCP records away from others**

On a room booking MCP (Model Context Protocol) server where staff have their own accounts, presenting a valid `event_id` through Claude shouldn't be enough to change an event. The developer decides who is allowed, whether that is just the person who created the event or the whole team, and stores that decision with the ID. When a request arrives from someone outside the stored list, the server turns it down. This practice of recording and checking who may use each handle applies to MCP servers where people sign in.